**Promoting a stored plugin build from a Python release script**

Once a stored build of an organization-owned plugin is approved, a release script has to make it the version that Claude Enterprise members receive. In Python that is one Plugins API call, made with an Enterprise Admin API key that has `write:plugins`:

```python
client = anthropic.Anthropic()

plugin = client.organization.plugins.update(
    "plugin_01Hq3vX8kZcN2mB7pR4tY9wL",
    served_version_id="pluginver_01Jd5sK2nQ8wE4rT6yU1iO3p",
)
```

Success shows in two fields of the returned plugin: `"served_version_id": "pluginver_01Jd5sK2nQ8wE4rT6yU1iO3p"` and `"served_version_pinned": true`. The method responsible is `client.organization.plugins.update`.